`credentials.delete`, under `client.beta.organization.claude_tag.bundles` in the Anthropic Python SDK, accepts a credential ID followed by `bundle_id`. It removes the credential from a Claude Tag Bundle, which stores secrets for services that Claude calls from Slack, and returns an object whose `bundle_credential_id` is the deleted ID. Read-only credentials must be deleted in claude.ai. The delete can't be undone, and the Claude Tag API is in beta for Claude Enterprise organizations only.

```python
import anthropic

client = anthropic.Anthropic()

deleted = client.beta.organization.claude_tag.bundles.credentials.delete(
    "apc_01SvpyRQK3nN6eH9uhRA7n1q",
    bundle_id="capp_011CZkZjLP1cWxj5EtMmdgbq",
)

print(deleted.bundle_credential_id)
```